A paralegal at a small personal injury firm keeps her case files in Filevine and does much of her drafting in Claude. She has heard that Filevine offers its own AI helper for legal work and wonders whether it can be reached from Claude.

It can. LOIS is Filevine's legal AI assistant, and a LOIS connector is listed in the Claude marketplace at claude.com/marketplace/plugins/lois. The listing sums up its purpose in one line: "Ask questions about your Filevine matter documents and get answers grounded in them."

To set it up, she opens that marketplace page and chooses "Add to Claude," which opens in a new tab. Her firm needs a Filevine account with the LOIS product, since the connector requires one.